An internal tools developer is building a small script that lets teammates formally declare an outage in Datadog and move it along as the work progresses.

The incident endpoints do this, with a warning. The endpoint reference in the `datadog-api` skill of Anthropic's claude-tag-plugins repository describes Datadog's endpoints under `/api/v2/incidents` as unstable/beta and says their shapes may shift, so his script may need changes later.

`POST /api/v2/incidents` creates an incident. The body is a JSON:API envelope, meaning the fields sit inside `data` with a `type` and `attributes`:

```json
{"data":{"type":"incidents","attributes":{
  "title":"Checkout errors",
  "customer_impacted":false,
  "fields":{"severity":{"type":"dropdown","value":"SEV-3"}}
}}}
```

Severity is a dropdown field, here set to `SEV-3`. Afterwards `PATCH /api/v2/incidents/{id}` updates fields and handles state transitions.